**`context_management` rejection and Claude Code's retry**

`context_management` is the request body field that pairs with the context management beta header in Claude Code requests. When the upstream provider behind an LLM gateway rejects the field or its `anthropic-beta` value, Claude Code resends the request once without them, and later requests omit them. It recognizes the rejection by its message, for example one containing `context_management: Extra inputs are not permitted`. Before v2.1.304, Claude Code didn't retry this rejection.